**I rolled out the SIEM export settings for Claude Code. What's the quickest test that it works, and what do I do if the SIEM stays empty?**

Open a Claude Code session that runs under the SIEM configuration and submit a prompt. Then search your SIEM for the `claude_code.user_prompt` event. Finding it confirms that OpenTelemetry events are arriving.

If nothing shows up, start Claude Code with a debug log:

```bash
claude --debug-file <path>
```

Open the log written to that path and look for `[3P telemetry]` export errors. The label 3P means third-party, and Claude Code uses it for failures from the exporters you configure. Lines prefixed `[Anthropic telemetry]` concern Anthropic's separate operational telemetry and don't point to a problem with your setup.